**What you give up by renting a browser from a service**

Control over outbound traffic and host isolation passes to the provider when Claude's browser comes from a hosted service, so find out which destinations its network can contact. Your egress policy stops applying. You do keep the checks that the beta browser toolset in the Claude Python and TypeScript SDKs executes in your process for any remote browser, namely `confirm`, the URL policy, and request interception. For the requests the browser makes, the one check left to you is the driver's request hook.